**What automatic access token refresh needs from the pod environment**

Automatic renewal of the Anthropic access token is handled by the Anthropic SDK when a Kubernetes pod uses Workload Identity Federation and its environment is filled in. The token's location, given in `ANTHROPIC_IDENTITY_TOKEN_FILE`, is one part. The spec also identifies the federation rule, the organization, the Anthropic service account and the workspace, the last being required for a rule that spans multiple workspaces. Those values go in `ANTHROPIC_FEDERATION_RULE_ID`, `ANTHROPIC_ORGANIZATION_ID`, `ANTHROPIC_SERVICE_ACCOUNT_ID` and `ANTHROPIC_WORKSPACE_ID`.